Priya teaches high school chemistry and uses Claude most evenings to plan lessons. A colleague mentioned looking up live shows from inside Claude, and Priya wanted to know whether such an add-on existed and where to get it.

It does exist. Ticketmaster is listed as a plugin in the Claude marketplace on claude.com, at https://claude.com/marketplace/plugins/ticketmaster. The tagline under its name reads "Search Ticketmaster For Events And View Tickets", which states the plugin's purpose: searching Ticketmaster's events and looking at the tickets for them.

To set it up, Priya opens that listing page and selects the "Add to Claude" button, which opens in a new tab. The listing page is where the Ticketmaster plugin is added to Claude.